After running `mcp-publisher publish`, a developer may want to check that the Model Context Protocol (MCP) server is really listed in the MCP Registry, which is currently in preview. The check is to look the server up by name through the Registry API and see whether its metadata comes back in the JSON results. That lookup uses the `search` query parameter on the `/v0.1/servers` endpoint, here for the server `io.github.my-username/weather`:

```bash
curl "https://registry.modelcontextprotocol.io/v0.1/servers?search=io.github.my-username/weather"
```